Reviewing modified code for quality and security without risking unintended changes can be arranged through tool permissions. Withholding `Write` and `Edit` while granting `Read`, `Grep` and `Glob` produces a specialized assistant to which Claude delegates the review automatically, according to Anthropic. This setup is the code-reviewer subagent, the example of subagents (a feature of Claude Code and the Claude Agent SDK) in Anthropic's March 5, 2026 guide "Skills explained."